**Server-side classifier review in sessions without feature flags**

Server-side classifier review, in which the server checks Claude Code's auto mode actions as part of the session's model requests, has a rule for sessions that don't fetch feature flags. From Claude Code v2.1.282, such a session on a direct connection to the Anthropic API asks the server by default. The rule covers any kind of session. Turning telemetry off is one example of why a session might not fetch feature flags.